**`WorktreeRemove` when deleting a background session**

The Claude Code `WorktreeRemove` hook, which cleans up worktrees made by your `WorktreeCreate` hook, is subject to extra rules on a background-session delete. Before running the hook, Claude Code verifies the stored worktree path and refuses one that is a symlink or passes through a symlink below the repository root. If the worktree still contains files, the hook runs only when you confirm the delete in agent view. Running `claude rm` on such a session keeps both the session and the worktree.